**My understanding is that Claude's PointOne connector is read-only. Correct?**

No, it supports changes as well. Through the connector for PointOne, the AI-powered timekeeping and billing-compliance platform for law firms, users can create, update and archive time entries, and they can start and stop timers from Claude. They can also submit entries for billing. Some conditions apply. The entries that users create, update and archive are their own. Only eligible entries can be submitted for billing, and submission happens after confirmation. Each of these actions also stays subject to the user's permissions, firm settings, ownership restrictions and ethical walls.